**Upgrading web search can change eligibility**

Moving a Claude Messages API integration to `web_search_20260209` or a newer version removes its default eligibility for three arrangements at once: HIPAA readiness, Legacy zero data retention (ZDR), and the beta Enterprise Frontier Safeguards ZDR. The cause is dynamic filtering, a default of these versions that depends on code execution. Don't expect the API to block such a request. To restore eligibility, disable the filtering by adding one field to the web search tool:

```json
"allowed_callers": ["direct"]
```